`X-CMA-Assignment-Nonce` is the header that `cma-dispatcher` (anthropics/anthropic-cli) reads to authenticate `GET /work-item` on the direct path (`direct`), where it creates each CMA session's Sandbox with no claim. The request is accepted only when the nonce matches a live sandbox in a constant-time compare, the TCP peer address is that sandbox's pod's address, and the pod is observed Running. A deleted pod or a changed address is refused, and every ambiguity fails closed.